To stand up an Enterprise Frontier Safeguards (EFS) storage bucket for Claude on Amazon S3 with Terraform, make one directory per bucket and put only the Claude Console's setup file in it, unedited. Use credentials for the bucket's future owner account, run `terraform init`, and then apply:

```bash
AWS_REGION=us-east-1 terraform apply -var "bucket_name=<bucket name>" \
  -var "organization_id=<organization id>" -var "region=us-east-1"
```

The final step is the Console's "Test setup" button. Version limits sit in the `terraform` block of `customer-bucket-setup.tf`: `required_version = ">= 1.5.0"`, and `>= 5.0, <= 6.75.0` for the `hashicorp/aws` provider.